An eval harness may give a case two tries and mark it passed when one of them succeeds. In a search for a cheaper Claude configuration at equal or better quality, an arm's result produced under that rule should not yet be believed. Part of verifying the eval's wiring is finding this behavior and switching it off before trusting any tested configuration. The setting to look for is auto-retry scoring that passes on either attempt.